**Q: I like small, single-purpose profiles. Can I ship one that contains only the key for preinstalled SSH host programs and leave everything else alone?**

Such a profile doesn't leave everything else alone. A profile or policy that sets only `sshHostProgramsPreinstalled` keeps the device's local configuration in force, but it changes other Claude Desktop behaviors on that device.

To turn the feature on, set `sshHostProgramsPreinstalled` to `true` in the machine-level profile or policy, together with your other Claude Desktop keys. With the key on, SSH remote sessions use the remote server and Claude Code that you installed on the host. Deliver it through device management, and warn users first, because turning the key on interrupts running work on the hosts.